**Regenerating or extending the assistant-ui components in the Managed Agents quickstart**

To regenerate or extend the assistant-ui components bundled with the assistant-ui × Claude Managed Agents quickstart (`managed-agents/assistant-ui` in anthropics/claude-quickstarts), its NOTICE.md directs developers to a command. Paths such as `components/assistant-ui/`, `components/ui/` and `hooks/` should not be regarded as source code belonging to the quickstart, because they are copy-in components, files added the way any assistant-ui app adds them. The command that added them, and that serves for later regeneration, appears in the notice with an ellipsis after the first two component names:

```
npx assistant-ui@latest add thread thread-list ...
```